# Worked example: resuming a session with limits in the Python Agent SDK

A developer has a script that resumes an earlier Claude Code session through the Python Agent SDK. She wants to cap how far it runs and to remove deprecated options.

**Step 1: choose the session fields.** In `ClaudeAgentOptions`, `resume` takes the ID of the session to resume, while `continue_conversation` (default `False`) continues the most recent conversation. She has an ID, so she uses `resume`. She omits `session_id`, which cannot be combined with `resume` or `continue_conversation` unless `fork_session` (default `False`) is also set. The remaining session fields keep their defaults: `enable_file_checkpointing` is `False`, `session_store_flush` is `"batched"`, `load_timeout_ms` is `60_000`, and `resume_session_at`, `resume_drops_turn` and `session_store` are `None`.

**Step 2: set limits.** Both `max_turns` and `max_budget_usd` are `None` until assigned. The same default applies to `model`, `fallback_model`, `thinking`, `effort`, `task_budget` and `output_format`. Only `betas` differs, starting as an empty list.

**Step 3: drop deprecated fields.** Her script set `max_thinking_tokens`, which is deprecated in favor of `thinking`, and `debug_stderr`, which is also deprecated. She deletes both. She needs no thinking configuration, so `thinking` stays unset, and she passes a `Callable[[str], None]` to the `stderr` field.

```python
import asyncio
from claude_agent_sdk import query, ClaudeAgentOptions


def log_stderr(text: str) -> None:
    print("stderr:", text)


async def finish(saved_session: str):
    options = ClaudeAgentOptions(
        resume=saved_session,
        max_turns=5,
        max_budget_usd=2.0,
        stderr=log_stderr,
    )
    async for message in query(prompt="Finish the refactor", options=options):
        print(message)
```

She runs it with `asyncio.run(finish(saved_session))`, where `saved_session` holds the earlier session's ID.